In a fleet where some devices still run an older Claude Desktop on 3P, a local MCP server can go missing if its `managedMcpServers` entry lacks a top-level `command`: older versions and some later ones drop such an entry. Older versions also read only the entry's own values, skipping the per-system ones in `platformOverrides`. The interim layout, until every device is updated, places the Windows values directly in the entry.

```json
"command": "C:\\Tools\\wiki-mcp.exe",
"platformOverrides": {
  "linux": { "command": "/opt/wiki/wiki-mcp" }
}
```